A Messages API request can involve two models: an executor that writes the response and an advisor that reads the conversation and returns a plan. The second model is declared as a tool. The developer adds a definition to `tools`, names the advisor in its `model` field, and can adjust it with `max_uses`, `max_tokens` and caching options. Executor and advisor must form a valid pair, or the API returns `400 invalid_request_error`. The definition belongs to the beta advisor tool (header `advisor-tool-2026-03-01`), and its type is `advisor_20260301`.